An element reference such as `ref_3`, produced by `read_page` or `find` in Claude's browser use tool (`browser_toolset_20260801`), is scoped to the tab that produced it. It remains valid until that tab navigates or its DOM changes materially. Your application assigns these references, and it must not renumber the ones already handed out for a tab before that tab navigates. Renumbering silently invalidates references that Claude still holds.